Vibecode evaluated other leading AI models and uses Claude as the default model within the Vibecode app, which lets people build mobile apps from their phone. In Anthropic's case study, co-founder Riley Brown said: "Claude has consistently been the best AI model that we've used. It's not really close." Brown also said, "Without it, people wouldn't be able to build apps directly on their phone."